Anirudh Ravula, Head of AI at the cybersecurity startup Cogent, summarized the company's experience with Claude in its case study on claude.com: "Claude consistently performed best on complex, agentic workflows, especially multi-step investigations requiring policy adherence and sustained reasoning across multiple tools." Cogent had compared multiple model providers on internal benchmarks before deploying Claude Opus and Haiku models in production.